**Q: Our Claude Desktop comes from the Microsoft Store. Can it use Windows' OpenSSH client for remote sessions, and are there catches?**

A: It can. In a Microsoft Store installation, the app's built-in SSH client connects unless `sshTransport` (Claude Desktop 1.52386.0 or later) is set to `system-openssh`. That value brings two limits. First, the Store app can't ask for a password, a one-time code, or a key passphrase, so users need a sign-in method with no prompt, such as a key held by the SSH agent. Second, it can't ask about a host key that isn't on record, so have users connect to each host once from a terminal before they add that host in the app.